Registering a custom tool, one that your application runs itself, is the Claude Managed Agents (beta) answer when vault credentials don't fit. Self-hosted sandboxes are one such case, since `environment_variable` credentials are not yet supported there. The agent emits `agent.custom_tool_use`. If its `evaluated_permission` shows the call is allowed, your orchestrator makes the call with the secret it already holds and replies with `user.custom_tool_result` on the same authenticated event stream. No public endpoint is exposed, and the secret stays out of the sandbox.